**Q: Midway through a long job, our MCP server wants to ask "overwrite the existing files?" How does the agent reply to that?**

It can't. In Claude Managed Agents (beta), a session has no way to give input to an MCP Task, the kind of long-running MCP call available to sessions with async tools. When a task asks for input, Anthropic's server closes the call with an error result and sends the MCP server a request to cancel the task. The same happens when Anthropic's server ends the script that made the call, such as at an interrupt.

A cancel request doesn't guarantee a stop. The work might still complete on the MCP server, so check there before you assume that nothing was written.